The phrases `Please think hard before responding.` and `Answer directly without deliberating.` steer Claude's adaptive thinking for one turn on Claude Platform. Adaptive thinking is Claude's per-request decision about whether and how long to reason. Put the chosen phrase at the end of the user message: the first asks for more thought and the second asks for a direct reply. The cached prompt is left unchanged.